**Why Cowork can't render `.eps` or `.ps` files**

Asking Claude in Cowork to render an `.eps` file, convert a `.ps` file, or shrink a PDF with `gs` no longer works, and `ps2pdf` and `pdf2ps` can't be run either. All of these depended on one component. That component was Ghostscript, which Claude Desktop v6.6395.0 took out of Cowork on 2026-11-17.